**How Claude Code protects GitLab credentials**

Protection for GitLab secrets widened in Claude Code 2.1.232, released on August 13, 2026. The sandbox and credential-path protection given to `gh` was extended to the `glab` CLI config store. Full redaction was added for routable tokens beginning with `glpat-` or `gldt-`. Tokens from nine further families came under secret redaction as well: `glagent-`, `glcbt-`, `glffct-`, `glft-`, `glimt-`, `gloas-`, `glptt-`, `glrt-` and `glsoat-`.